Zero data retention (ZDR) does not cover Claude's code execution tool. Its status is "Not eligible", and the applicable endpoint is `/v1/messages` with the `code_execution` tool. The tool runs Claude's commands in server-side sandbox containers, and the data in those containers, which includes uploaded files, execution artifacts and outputs, is retained for up to 30 days. A workload that has to run under ZDR cannot depend on this tool.